Stability order and rendered order must agree for Claude API prompt caching to work. Stability order ranks inputs from fixed to volatile, and rendered order is their physical sequence in the prompt. Stable content has to come first in that sequence. A timestamp interpolated into the system prompt header breaks the rule: it puts a volatile value ahead of stable text, and everything after it becomes uncacheable. Adding `cache_control` markers further down does not change that outcome.